`respondToBashCommands` is a key in Claude Code's settings.json that relates to bash mode, where commands are entered with `!`. Since version 2.1.186, a `!` command triggers Claude to respond to its output automatically. Setting the key to `false` keeps the previous behavior, in which the output served as context only:

```json
"respondToBashCommands": false
```

Bash mode later gained live file path autocomplete, in version 2.1.193.